At a regional university, learning technologist Sam manages Canvas, where instructors post their courses. Several lecturers have started adding plain web links to Claude in their course pages, each with different instructions, and students keep writing to the help desk with the same questions.

Claude for Education is the industry solution for institutions like Sam's. It includes Canvas LTI integration; LTI (Learning Tools Interoperability) is the standard for plugging outside tools into a learning platform such as Canvas. It also includes FERPA-compliant data controls, FERPA being the United States law on student education records. Sam can work from the admin deployment guide that comes with Claude for Education, set up the Canvas integration in place of the loose links, and send students to the end-user FAQs.